Fatima turned thinking off in Claude Code weeks ago and forgot about it. Facing a hard concurrency bug, she raised the effort level to `max` and got an error, with no memory of which setting might be in the way.

Claude Code 2.1.243 (August 25, 2026) improved the error shown when effort `xhigh` or `max` is used with thinking turned off. The message now names three things: the effort level in use, the setting that disabled thinking, and the fix:

```
/effort high
```

On 2.1.243 or later, Fatima reads the error to learn which setting switched thinking off, then runs `/effort high` to clear the conflict. The same message applies if she picks `xhigh` while thinking is off.